One PHP codebase for a conference-scheduling tool ships in two builds: one calls Claude through Amazon Bedrock, the other through Google Vertex AI. The build script installs only `anthropic-ai/sdk` and `guzzlehttp/guzzle`, and the developer asks whether that covers both clouds.

It does not. Two cloud clients in the Anthropic PHP SDK each depend on an extra Composer package. The Bedrock client, `Anthropic\Bedrock\MantleClient`, reads AWS credentials from the environment, which needs `aws/aws-sdk-php`. The Vertex AI client, `Vertex\Client`, needs `google/auth`.

```bash
# Bedrock build
composer require aws/aws-sdk-php

# Vertex AI build
composer require google/auth
```

With those installed, the Bedrock build creates its client as `new MantleClient(awsRegion: 'us-east-1')`. The Vertex AI build calls `Vertex\Client::fromEnvironment(region: 'global', projectId: 'my-project-id')`.